Centralized management, a Claude beta announced on November 5, 2026, lets a company handle four things once at the parent organization level: single sign-on, directory sync (SCIM), domain verification and groups. The parent organization represents the company across its Claude Enterprise and Claude Platform organizations, so these items are managed there rather than separately inside each organization.